The summary that Claude produces through on-demand compaction, a beta Claude API feature, can be read as plain text, but it has to be sent back unchanged. It arrives as one signed unit, and later requests must carry that unit just as it came. The readable summary sits in the `content` field and the signature in the `signature` field, both inside a single block with `"type": "compaction"`, known as the `compaction` block.